Nadia, a developer on a Windows workstation, asks Claude in Claude Desktop on third-party (3P) to run her test script. The job begins normally, yet every shell command Claude tries fails. Nothing had stopped her from starting the job, so she assumes the machine is fine and the script is broken.

A task that starts doesn't prove that the device can run Claude Desktop's virtual machine, which the app runs locally for tasks. On some Windows devices, the app finds out that the virtual machine can't run only when it fails to start, for example because virtualization is off in the firmware or because a security policy blocks it. On these devices, tasks start in every version of Claude Desktop, and the shell commands that Claude runs in them fail. Nadia asks IT to check the firmware's virtualization setting and the security policies applied to her workstation.